**Q: Our guest lists are long, so I'm hoping the RSVPify connector for Claude has batch operations. I believe it does, but can you confirm?**

It does. Among the tools, meaning the named actions Claude can call, RSVPify's Claude marketplace listing shows several with a `bulk_` prefix, including:

- `bulk_group_guests`
- `bulk_ungroup_guests`
- `bulk_tag_guests`
- `bulk_untag_guests`
- `bulk_update_import_contacts`
- `bulk_update_plus_one_allowance`

Four of them come in pairs: grouping has a matching ungroup tool, and tagging has a matching untag tool. The other two are update tools, with `bulk_update_import_contacts` named for import contacts and `bulk_update_plus_one_allowance` named for the plus-one allowance.